The header `anthropic-beta: oauth-2025-04-20` is worth trying when the Claude API answers 401 to a raw HTTP call that presents an OAuth token. Anthropic's Python and TypeScript SDKs attach it on their own whenever they use an OAuth or federation token, but a hand-built request has it only if the author adds it:

```sh
-H "Authorization: Bearer $(ant auth print-credentials --access-token)" \
-H "anthropic-beta: oauth-2025-04-20"
```

The first line takes the token from Anthropic's `ant` CLI.